Start from the main checkout when resuming a Claude Code session whose worktree has no git metadata or is a repository in its own right. Do the same instead of starting in a subfolder of a worktree you made yourself using `git worktree add`. From inside those locations, Claude Code refuses re-entry because it can't vouch for the worktree there. This launch-directory rule for `--resume` covers every worktree except the git ones Claude Code created in `.claude/worktrees/`.